Rafael, a bootcamp student, wants Claude Code to start with the same model every time he opens his terminal. He found two nearly identical commands, one ending in `~/.zshrc` and one in `~/.bashrc`, and can't tell which is meant for his laptop.

The default model comes from the `ANTHROPIC_MODEL` environment variable, which goes in the config file of whichever shell he uses. The first step is to check the shell type:

```bash
echo $SHELL
```

An answer of `/bin/zsh` means zsh, the macOS default, so the export line goes in `~/.zshrc`. An answer of `/bin/bash` means bash, the Linux default, so it goes in `~/.bashrc`. After adding the line, Rafael runs `source` on that file, closes the terminal completely, reopens it and runs `claude`. The variable applies to terminal sessions of Claude Code.